**Target-typed `new()` messages need a class name in the C# `Anthropic` package v13**

Claude API messages in v12 of the C# package were commonly written with a bare `new()` and a `Role` value. Version 13 (API version `2026-10-21`) dropped the `Role` enums from `Anthropic.Models.Messages` and `Anthropic.Models.Beta.Messages`, so the class name now conveys the role. Make two edits: delete `Role`, and name the class.

```csharp
// v12
Messages = [new() { Role = Role.User, Content = "Hello, Claude" }],

// v13
Messages = [new UserMessageParam { Content = "Hello, Claude" }],
```

No cast is required, thanks to an implicit conversion to the `MessageParam` union. A shorter equivalent is `new UserMessageParam("Hello, Claude")`.